**Q: Want to re-run the cookbook's classification eval on Claude Haiku 5.5. Anything to change?**

Yes, remove the temperature settings. According to the classification evaluation README in Anthropic's claude-cookbooks repository, current models reject a non-default `temperature`. The checked-in Promptfoo configuration, `promptfooconfig.yaml`, is the recorded temperature sweep on `claude-haiku-4-5`, a run that compares different values of that sampling setting. To re-run the evaluation on Claude Haiku 5.5, the README says to drop the `temperature` lines and compare models instead. The thing that varies in your run then becomes the model, where the recorded run varied the temperature.